**Runbook: interleaved thinking for Claude Haiku 4.5 on Amazon Bedrock (`bedrock-runtime`)**

**Scope.** This covers a tool-calling workload that needs Claude to think between tool calls, which is called interleaving. Claude Haiku 4.5 has no adaptive thinking, so it uses extended thinking with a fixed `budget_tokens`.

**Step 1: confirm availability.** Extended thinking is stable on Amazon Bedrock (`bedrock-runtime`), and also on the Claude API, Amazon Bedrock, Claude Platform on AWS, Microsoft Foundry, and both Anthropic managed and Google managed Claude Models on Google Cloud. Its listed model IDs are `claude-haiku-4-5-20251001`, `claude-opus-4-5-20251101`, `claude-opus-4-6`, `claude-sonnet-4-6` and `claude-mythos-preview`.

**Step 2: add the beta to the request body.** On `bedrock-runtime` it belongs in the `anthropic_beta` array:

```json
{
  "anthropic_beta": ["interleaved-thinking-2025-05-14"]
}
```

**Step 3: size the budget for the turn.** With interleaving, one budget pays for every thinking block in the assistant turn. It may therefore be larger than `max_tokens`, which is allowed only in this case, and it must still fit the model's context window.

**Step 4: omit effort.** Claude Haiku 4.5 doesn't support it. If the workload moves to Claude Opus 4.5, effort can be set together with the budget. Opus 4.5 likewise lacks adaptive thinking and interleaves with the same beta.

**Step 5: note the behavior elsewhere.** Where the beta has no effect on a model, it is accepted and ignored by the Claude API, Amazon Bedrock (`bedrock-mantle`), Claude Platform on AWS, and Claude Models on Google Cloud (Anthropic managed and Google managed).